**Failures that leave the customer's token intact**

Several outcomes of a token refresh do no harm to a Linked billing customer's credentials in the Claude Platform OAuth beta. A request that timed out while connecting never delivered the refresh token, so a later attempt is safe. A `429`, a `503` refusal (it carries `retry-after` and `"type": "error"` at the body's top level), and `4xx` errors other than `invalid_grant` all mean that `auth.claude.com` revoked nothing. Classify each failure by whether the token arrived and was used, since that decides whether resending is allowed.